`aws/aws-sdk-php` and `aws-sdk-core` are the AWS libraries that sit next to the Anthropic SDK when PHP and Ruby projects call Claude in Amazon Bedrock (the `bedrock-mantle` endpoint). Rust follows a different pattern: it turns on the `bedrock` feature of `anthropic` and adds `tokio` with the `macros` and `rt-multi-thread` features.

```bash
# PHP
composer require anthropic-ai/sdk aws/aws-sdk-php

# Ruby
bundle add anthropic
bundle add aws-sdk-core

# Rust
cargo add anthropic --features bedrock
cargo add tokio --features macros,rt-multi-thread
```